**Q: Where can parallelism actually go in a Claude API system, and what stops it at each layer?**

There are three places.

- **Tool calls.** Independent read-only calls can run concurrently. Tools with side effects or a required order are the exception, and near-instant tools aren't worth it.
- **Subagents.** Independent subtasks that currently run one after another can go to subagents working side by side. Each subagent reads its own context, so cost can rise, and requests sent together don't share a cache.
- **Whole tasks.** A job that must finish sooner can run its independent tasks concurrently, until rate limits become the bound.

Find out where the time goes first, then pick the level that matches the largest wait.